**SEP-2106 bans automatic network `$ref` dereferencing**

SEP-2106, the Final Model Context Protocol (MCP) proposal created 2026-01-06, says implementations MUST NOT automatically dereference `$ref` values in tool schemas that resolve to a network URI. A network URI here is anything other than a same-document JSON Pointer, such as `#/$defs/Foo`, or an internal `$anchor`. "Automatically" means as part of normal validation or schema processing, without explicit operator action. The rule blocks malicious tool definitions from making the host fetch arbitrary URLs. An opt-in fetching mode remains permitted if it is disabled by default.